**Error 8 (Too Frequent) on the Zoom Video SDK command channel**

Error 8 (Too Frequent) is a common issue listed in the Windows command channel example of the partner-built Zoom plugin, found in Anthropic's knowledge-work-plugins repository. Its cause, according to that example, is sending faster than the Zoom Video SDK command channel allows, which is 60 messages per second. The recommended fix is to add rate limiting to the code that sends the commands.